**How do I make our CI job fail if a Claude Code plugin doesn't load?**

Inspect the plugin fields of the `system/init` event, the session metadata event that `claude -p` emits with `--output-format stream-json`. Two fields matter:

| Field | Contents |
| - | - |
| `plugins` | Plugins that loaded successfully, each with `name` and `path` |
| `plugin_errors` | Load-time errors, each with `plugin`, `type`, and `message` |

The `plugin_errors` array covers unsatisfied dependency versions as well as `--plugin-dir` load failures, such as a missing path or an invalid archive. Claude Code omits the key when there are no errors, so don't expect an empty array on a clean run. Fail the job when `plugin_errors` is present with entries, and print each `message` to show what went wrong.